At a real-estate listings company, one analyst has moved into engineering and needs to manage API keys, while a contractor has finished and should leave the Claude Console organization. The platform engineer wants both changes scripted.

The Claude Admin API covers both. In the Python SDK, `client.organization.users.update` takes the user ID and a new `role`; the `developer` role can use playground and manage API keys. `client.organization.users.remove` takes a user ID and removes that member from the organization. In a Claude Console organization, run such changes with an `org:admin` access token in `ANTHROPIC_AUTH_TOKEN` and with `ANTHROPIC_API_KEY` unset, since the SDK sends the API key when both exist. The `user_...` placeholders stand for the two people's IDs.

```python
import anthropic

client = anthropic.Anthropic()

user = client.organization.users.update("user_...", role="developer")
print(f"role: {user.role}")

removed_user = client.organization.users.remove("user_...")
print(f"id: {removed_user.id}")
```